While tidying her list of Claude Code agents on Friday, Yuki, a technical writer, removed an entry for a documentation job. On Monday she realizes that she needs to continue that work and wonders whether it is gone.

Claude Code 2.1.212 gave her a way back. In that release, typing `/resume` in the agent view began opening a picker of past sessions. The picker includes sessions deleted from the list, and the chosen one resumes as a background session.

Yuki goes to the agent view and types:

```
/resume
```

She finds the documentation session in the picker, even though she deleted it from the list, and selects it. The session then resumes in the background. This behavior applies when `/resume` is typed in the agent view.